Review `system_message_supported`, a setting of model entries, before enabling `system.message` events for a newer model on a self-hosted Claude Managed Agents server. Those events are off by default for a model newer than the server's release. The default is the same under all five `inference.provider` values: `anthropic`, `bedrock`, `vertex`, `foundry` and `gateway`. If you change a setting, restart your servers.